**Two requirements for a SAML connection to Claude for Government**

An agency that wants its members to sign in to Claude for Government through a SAML identity provider has two things to get right. First, the provider has to sign the assertion, not just the response. Second, the provider's federation metadata has to arrive as text: no URL is ever fetched, so a link to the metadata cannot stand in for it. The tenant administrator downloads the provider's XML file and pastes all of it into the field named **IdP metadata XML** on the Identity and access page.